**Q: My custom MCP server in the Claude Agent SDK keeps gaining tools, and typing each name into `allowedTools` is getting tedious. Is there a shortcut?**

Use a wildcard. When a server has more than one tool, `allowedTools` (`allowed_tools` in Python), the option that pre-approves tool calls, can name each tool individually or cover the whole server at once. For a server registered under the key `weather` in `mcpServers`, the individual form in TypeScript is:

```typescript
allowedTools: [
  "mcp__weather__get_temperature",
  "mcp__weather__get_precipitation_chance"
]
```

The wildcard form covers every tool that the server exposes:

```typescript
allowedTools: ["mcp__weather__*"]
```

In Python, write `allowed_tools=["mcp__weather__*"]` in `ClaudeAgentOptions`.